**Briefing: Claude Opus 5**

Claude Opus 5 is an Anthropic language model, identified by the model ID `claude-opus-5`. In its changelog entry for the release, Anthropic calls the model thoughtful and proactive, and says that it gets close to the frontier intelligence of Claude Fable 5 for half the price.

*Subscription plans.* The release changed two of Anthropic's plans. On Claude Max, Anthropic made Opus 5 the new default model. On Claude Pro, Anthropic announced it as the strongest model of the plan.

*Platforms.* Opus 5 can be used through five services:

- the Claude API
- Claude Platform on AWS
- Claude in Amazon Bedrock
- Claude on Google Cloud
- Claude in Microsoft Foundry

Claude Platform on AWS and Claude in Amazon Bedrock appear as separate entries in that list.

*Token limits.* A token is the unit of text that a model reads and writes, and the context window is the amount of text, counted in tokens, that the model can work with at once. For Claude Opus 5 the context window is 1M tokens. That figure is both the default and the maximum, so the window that a developer gets by default is already the largest one the model offers. A second limit applies to what the model writes: Opus 5 supports at most 128K output tokens.